**My team lead only approves GA features for production. Which ways of steering Claude mid-conversation qualify?**

Just one: mid-conversation system messages. They are generally available on the Claude API, Claude Platform on AWS, Amazon Bedrock, Vertex AI and Microsoft Foundry, on supported models (not Claude Sonnet 5, and not through Bedrock's Converse API).

Three neighboring features are still in beta on those same five platforms, and each has its own beta value:

- Mid-conversation tool changes: `mid-conversation-tool-changes-2026-07-01` (by reference), or `inline-tools-2026-09-15` (by value or by reference, on some platforms)
- Turn-scoped system messages using `clear_at`: `mid-conversation-system-clear-at-2026-08-21`
- Per-message `effort`: `mid-conversation-output-config-2026-07-01`

Being in beta on a platform doesn't mean every model or API there has it. Each of the three carries limits by model or by platform API.